**An empty result is a successful result**

When the National Weather Service lists nothing active for New York, the Ruby weather server from the Model Context Protocol (MCP) tutorial answers normally. The model reads "No active alerts for NY." and applications receive an `alerts` array with no items, which fits an output schema describing the array as "Active alerts, empty if there are none". The result is not marked as an error. The tool behind this is `get_alerts`, and with the Ruby MCP SDK its return value in that case amounts to:

```ruby
MCP::Tool::Response.new(
  [{ type: "text", text: "No active alerts for NY." }],
  structured_content: { alerts: [] }
)
```